`find_misconceptions_for_standard` is a Learning Commons Knowledge Graph call that returns research-grounded student errors together with instructional guidance.

```
find_misconceptions_for_standard(caseIdentifierUUID, subject="Mathematics")
```

The k12-check-for-understanding skill in anthropics/k12-teacher-skills puts the two parts to separate uses. The errors drive the design of distractors, the wrong answer options in an item. The guidance turns "revisit prior-grade content" into a named sub-skill or task type.